**`enabled` in a built-in tool override**

`enabled` is an optional field, boolean or null, on a per-tool override in the `configs` array of the Managed Agents `agent_toolset_20260401` toolset. It determines whether that tool is enabled and available to Claude, and its value overrides the `default_config` setting. You set it when calling the Claude API's Create Agent endpoint (`POST /v1/agents`), a beta that requires `managed-agents-2026-04-01` in the `anthropic-beta` header.

```json
{
  "type": "agent_toolset_20260401",
  "configs": [
    {"name": "web_fetch", "enabled": false}
  ]
}
```